A logistics company runs a freight-quoting assistant on Claude, and its platform lead wants the workspace's safeguards data to land in a cloud bucket the company already owns and administers. Before building anything, she needs to know whether that is possible and under which terms.

The fitting feature is customer-owned storage with Enterprise Frontier Safeguards (EFS). A workspace can be set to use the company's own bucket, on either Amazon S3 or Google Cloud Storage, as its storage destination.

EFS is in beta. It is offered under the agreement the customer has with Anthropic. Examples of such an agreement are the Internal use only terms, the Commercial Terms of Service (https://www.anthropic.com/legal/commercial-terms), and the Service Specific Terms (https://www.anthropic.com/legal/service-specific-terms). The lead should therefore read the agreement that applies to her company and plan around the feature's beta status.